A scripted setup of customer-owned storage, the Enterprise Frontier Safeguards (beta) feature that keeps Sealed Safety Data in your own Amazon S3 bucket, still needs one visit to the Claude Console. After the bucket is registered through the Admin API, someone with the Organization Admin role must fetch the prefilled setup file. Resources built by other means are acceptable provided that they match this file. The route to it starts on the Data retention page: choose **Organization**, then **Finish setup** next to your bucket, and go as far as the **Create in AWS** step.